**CORS requests from ZDR organizations**

CORS (cross-origin) requests are what a browser makes when a web page calls the Claude API directly. For organizations with a zero data retention (ZDR) arrangement, meaning Legacy ZDR, the Claude API rejects these requests, so direct browser calls do not work. A web application in such an organization has to send its Claude API requests from its own back end.